At a payments company, Grace's fraud check has to finish before the authorization times out, and a late answer from Claude is of no use to her. She needs the call to stop when time is up.

The `timed_stream()` helper in the Claude Cookbook's latency optimization notebook enforces a task deadline on a streamed Claude API call in Python. The deadline is a `time.perf_counter()` reading, and the time remaining becomes the request's `timeout`:

```python
start = time.perf_counter()
if start >= deadline:
    raise TimeoutError
request["timeout"] = deadline - start
```

At the deadline the helper cuts the reply off and raises `TimeoutError` without retrying, so Grace catches that exception and runs her fallback. One case escapes the limit: a connection that goes completely silent can run past the deadline, because it ends only once no data has arrived for as long as was left when the request was sent.